Rosa leads a team of five backend developers who use Claude Code. Her team's setup has grown past a single skill. There's a reviewer agent, a hook that runs a linter after each edit, and an MCP server, and she copies the pieces by hand into every new project.

A Claude Code plugin packages all of this as one directory that loads as a unit. Besides skills, a plugin can contain agents, hooks, MCP servers, LSP servers, and user configuration. Any mix works, and no particular component is required.

Rosa creates a plugin directory with a manifest at `.claude-plugin/plugin.json`, then places `skills/`, `agents/`, `hooks/hooks.json`, and `.mcp.json` at the plugin root. She tries it for one session with `claude --plugin-dir ./my-plugin`. One exception applies: plugin agents ignore the `permissionMode`, `hooks`, `mcpServers`, and `initialPrompt` fields, so agent files that set them should stay in `.claude/agents/`.